**My orchestrator runs Claude Opus 4.8 at `max` effort with subagents and plenty of tool calls. Is there a recommended number for the output cap, or do I guess?**

There is a concrete starting figure: 64k tokens. Whenever Claude Opus 4.8 runs at `max` or `xhigh`, the two highest settings of the effort parameter, give it a large max output token budget. The model needs that room to think and to act across its subagents and tool calls.

Treat 64k as a first value and adjust it as you watch real runs of your orchestrator. The advice is the same at both levels, so if you later move from `max` to `xhigh`, keep the budget large.